In a transcript viewer built by a freight forwarder, a user asks Claude to "compare these quotes", yet no quotes are visible and nothing says a file existed. The developer had dropped chat records as duplicates and kept only the cloud sessions.

For a chat in the unified Claude experience, including the part that ran in the cloud, the Compliance API's chat endpoints are the way to retrieve it. The remote session list (`GET /v1/compliance/apps/sessions/remote`) also returns the sessions that such a chat continues in, with `product_surface` of `cowork_remote`, so exporting both yields most of that work twice.

Both records should be kept, because each can hold content the other lacks. User messages in the remote session omit attached files and long pasted text, usually with no sign of them, while the chat lists them in `files`. One Claude Enterprise Compliance Access Key scoped `read:compliance_user_data` covers both.